**Double-counted and dropped stoppages**

A stoppage gets counted twice or dropped when two sources of downtime have to be reconciled, according to the downtime record contract of the claude-for-manufacturing plugin. The risk is concrete there: downtime events already reach `daily-production-report` through an MES or historian export. Giving diagnosed breakdowns a different shape would force a reconciliation step inside the report. To avoid one, a record emitted by the `breakdown-diagnosis` skill has to fit as another row of that same log, which is why `downtime-record.md` demands an exact match.